**An unset channel can still inherit an environment**

A Slack channel with no environment picked for it may run its Claude Tag sessions on one chosen elsewhere: in a name-matching channel rule, on its workspace, or on the organization-wide **Slack** page. For example, if an Owner set an environment on the workspace and no rule matches, the channel uses the workspace's choice. The channel's own picker, meanwhile, reads **Organization default**, the text shown on any scope where nothing has been selected.